# Code review: a script that creates Claude API enrollment links

A teammate submitted this shell script, which calls the Claude API's Create Action URL endpoint to get a Verification Portal link for a user profile's end customer. The pull request says that the printed output will be posted to a team-wide channel and reused whenever someone needs to enroll.

```bash
RESPONSE=$(curl https://api.anthropic.com/v1/user_profiles/$USER_PROFILE_ID/action_urls \
    -H 'Content-Type: application/json' \
    -H 'anthropic-version: 2026-10-21' \
    -H "Authorization: Bearer $ANTHROPIC_API_KEY" \
    -d '{"action": "enroll_end_user"}')
echo "$RESPONSE"
```

**Comment 1: the body has the wrong shape.** The `action` parameter is a `UserProfileAction`, which states what the person opening the URL does. For enrollment it is a `UserProfileEnrollEndUserAction` object rather than a bare string. Change the last argument to:

```bash
-d '{"action": {"type": "enroll_end_user"}}'
```

**Comment 2: the whole response is not the link.** What comes back is a `UserProfileActionURL` object with `type`, `expires_at` and `url`. The `type` field always reads `user_profile_action_url`. The value meant for the end-user is `url`.

**Comment 3: a shared channel is the wrong destination.** The link belongs with the person who takes the action, here the end-user whom this profile represents. Possession is enough to open it: any holder can do so until `expires_at`.

**Comment 4: the link cannot be reused indefinitely.** `expires_at` is an RFC 3339 date-time string, such as `2026-03-15T10:15:00Z`, and it marks the moment when the URL stops working. The script should keep that value alongside `url` and check it before handing the link out.